Project tags in Claude Enterprise, which attach a code such as `CC-1042` to a project for spend reporting, are not retroactive. Spend counts toward a tag only from the moment the tag is added, and earlier spend in that project is left out. Changing a tag later does not move past spend either; usage stays under the tag the project had at the time. Reporting itself begins when project tags became available to the organization, so earlier dates are not a full history.